**Rewriting the error for retired auto mode fallback checks**

For some organizations, the API no longer accepts the classifier requests that Claude Code sends with `"fallback_check":1` in `metadata.user_id`, which it uses when auto mode's server-side checks don't reach a session. The refusal comes back with status `400`. If an LLM gateway reshapes error responses before passing them to Claude Code, the status must remain `400`, and the identifying code must survive in one of two places: the `error.details.error_code` field or the error message text. That code is `auto_mode_gateway_check_retired`.